Marina operators stopped receiving their tide-and-berth summaries, but the developer's health check is green. It only confirms that each marina's billing connection status reads **Linked**.

That status can't detect this failure. The app uses Linked billing (Claude Platform OAuth, beta) and recently turned off operator-only authentication, the default under which the operator service account bills linked customers without their OAuth access tokens. With it off, a request from the service account alone that sets `bill_to: "user_profile"` for a linked customer gets `403 user_profile_not_billable`, while the customer continues to show as **Linked**.

The evidence is in the logs, so watch them for `user_profile_not_billable` and alert on it. A hit points to a request that still relies on the service account alone. Either move that request to the marina's access token, or return to the default by turning **Disable operator-only tokenless authentication** off.